# Decision guide: which Claude Code settings file should hold this key?

Claude Code has four settings scopes, named User, Shared project, Project local and Managed. A scope is the set of people and projects that a saved setting reaches. To place a key, work out who should be affected by it.

**Is it a personal preference that you want everywhere on this machine?** Use the User file, `~/.claude/settings.json`, in the `.claude` folder of your home directory. Theme, editor mode, default model and your own permission rules belong here. The file covers all of your projects on that machine, but a teammate's machine and a cloud session never see it.

**Should everyone working on this project have it?** Use the Shared project file, `.claude/settings.json`, inside the project folder. It suits team permissions, hooks, plugins and the environment variables the project needs. Commit it to version control, since teammates' clones and cloud sessions receive it only after a commit.

**Is it for you alone, in this one project?** Use the Project local file, `.claude/settings.local.json`. It holds personal overrides for a single project, and it is also the place to test a setting before sharing it with the team.

**Is it security policy or a compliance requirement for the organization?** That is the Managed scope. Managed settings arrive as a `managed-settings.json` file, as an MDM policy, or as server-managed settings from the claude.ai console. They cover every project on every machine the organization deploys them to, or that you sign in to with your organization account. Of the three delivery methods, only server-managed settings reach a cloud session.

| Audience | File |
| :- | :- |
| You, all projects on this machine | `~/.claude/settings.json` |
| Everyone in the project folder | `.claude/settings.json` |
| You, one project | `.claude/settings.local.json` |
| Everyone the organization deploys to | Managed sources |